**Can I name the waiting tool `pause`, and what do I write for it?**

Hi all! I'm wiring up async tools on the Claude Messages API, where slow tool calls get answered later. I gather Claude needs some tool for waiting. We'd like to call ours `pause` to match our naming style.

**Answer:** The name is fixed. The wait tool is one entry in the request's `tools` array:

```json
{ "type": "wait_20261101", "name": "wait", "max_wait_seconds": 600 }
```

Its `type` is always `wait_20261101` and its `name` is always `wait`, so `pause` isn't possible. `max_wait_seconds` is optional. The model has to support async tools, which Claude Opus 4.8 and newer models do; on an older model, a request with the wait tool returns a 400 error.